Midway through building her first Claude Cowork plugin, a marketing coordinator named Lena has two questions. She needs the exact format for a hook, and she would like to see what a finished plugin looks like before she goes further.

The create-cowork-plugin skill in Anthropic's knowledge-work-plugins repository on GitHub includes a reference file for each need. `references/component-schemas.md` holds detailed format specifications for every component type: skills, agents, hooks, MCP, legacy commands and CONNECTORS.md. The skill's implementation phase points to this file for exact formats when each component is created, so Lena's hook question is answered there. `references/example-plugins.md` contains three complete example plugin structures at different complexity levels, which Lena can compare with her own plan.